An online auction house needs catalog notes for an estate sale full of antique tools and militaria. No bidder is waiting on any single note, and the developer wants to hand over the whole set at once and later account for every lot.

Claude batch processing (Message Batches) matches that need. It runs many Messages API requests asynchronously and returns one result for each. That includes requests a safety classifier declines: they aren't dropped, but come back as `succeeded` with the stop reason `refusal`.

So the number of results matches the number of lots submitted, and each result is matched to its lot by `custom_id`. A full count doesn't mean every lot has a note, though. Once the batch has ended, the developer checks each stop reason and sends refused requests to another model, because batches have no server-side fallback.